An industry analyst is writing a note on a newly announced Anthropic beta and has two questions: who tried it before launch, and what actually changed?

The subject is Enterprise Frontier Safeguards (EFS), which pairs zero data retention (ZDR) with automated safety monitoring. In its December 17, 2026 announcement, Anthropic said it had been developing EFS with over 100 customers, including a quarter of the Fortune 100. That figure is Anthropic's own claim, and the analyst should attribute it that way.

The change was one of scope. Previously, EFS ZDR covered only a company's internal use of Claude. Customers like Blitzy, Grok Build, and Harvey had been working to bring it to their own customers in private beta. From December 17, 2026, companies building products on Claude could offer it to eligible customers in public beta.